Anthropic does not review the apps that people install from Claude artifacts, so trust in every author matters before granting an app its broadest power. With that power, the app can delete, change, or read the user's files and run any program, with no prompt for each action. The same grant includes the app's other permissions, except those the user or their organization has switched off. In the beta Install as app feature of Claude Desktop, this permission is named "Full access to this computer."